**Comparison: Board Updates, Investor Pitches and Slide Narratives in One Plugin**

Presentations & Slides Design - Automations.app appears among the plugins in the Claude marketplace, where its listing counts 23 original skills for designing presentations in PowerPoint, Google Slides and other decks. Three of those skills show how differently the listing frames its jobs.

| Skill | What it produces | What the listing names |
|---|---|---|
| `executive-board-update-deck` | Concise executive and board review presentations | Decision-focused metrics, risks, follow-through |
| `pitch-deck-story` | New or revised investor pitch decks | Coherent proposition, evidence, market, business model, milestones, precise ask |
| `presentation-story-architecture` | A coherent slide narrative, a story arc and an action-oriented slide outline | Inputs of authorized notes, research or a brief |

The first two skills are defined by who receives the deck. `executive-board-update-deck` addresses executives and boards, and its description stresses brevity and metrics chosen for decisions, with risks and follow-through alongside them. `pitch-deck-story` addresses investors and lists more components, running from the proposition and its evidence through the market, business model and milestones to an ask that is precise. Its description also covers revision, so it applies to a pitch deck that has already been drafted.

`presentation-story-architecture` is defined differently. Its description names no particular audience or deck type. It states what the skill starts from, which is authorized notes, research or a brief, and what it delivers, which is structure: the narrative across the slides, the arc of the story and an outline oriented toward action.